**Where to confirm that the Claude Enterprise seat change went correctly**

Each question an admin has after Standard and Premium seats flip to Claude Enterprise seats has its own place in Organization settings. Whether budget caps for the org and for individuals carried over is answered under Usage. Whether the seat total is right shows under Billing. A sample of users under Members reveals whether people hold the Claude Enterprise seat. Only where SCIM provisioning runs with group mappings turned on is there a fourth task: making sure group assignments point to the new seat type.